**Q: I'm coming from the TypeScript SDK and building a chat app in Python. What keeps the conversation going between turns?**

The class you want in the Python Agent SDK (`claude-agent-sdk`) is `ClaudeSDKClient`. It holds one conversation session open over many exchanges, and it corresponds to what the TypeScript SDK's `query()` function does internally: it gives you a client object that can continue a conversation. Python's standalone `query()` function starts a new session by default.

The constructor takes two optional arguments, `options: ClaudeAgentOptions | None = None` and `transport: Transport | None = None`. Every other method is async.

```python
import asyncio
from claude_agent_sdk import ClaudeSDKClient


async def main():
    async with ClaudeSDKClient() as client:
        await client.query("Hello Claude")
        async for message in client.receive_response():
            print(message)


asyncio.run(main())
```